**Q: We want Claude Desktop to run against our own inference provider. Should I write the config by hand, or is there a tool for it?**

Use the in-app configuration window. It is the recommended way to configure Claude Desktop for third-party inference, the setup called Claude Desktop on 3P. The window validates values as you enter them, and it shows exactly which fields your chosen inference provider requires, so you don't have to work that out yourself. It also computes the network egress allowlist for your settings.

To reach it, go to **Help → Troubleshooting → Enable Developer Mode**, then **Developer → Configure Third-Party Inference…**. From that one window you can build the configuration, test it, and either apply it to the device or export it.